Authentication in the `ant` CLI, the terminal tool for the Claude API, extends beyond the browser-based OAuth flow of `ant auth login`. The CLI supports signing in on a host that has no browser. Its other options include Workload Identity Federation, an API key, and Google Cloud credentials, the last of which are for Claude Models on Google Cloud (Anthropic managed).